A drug-safety physician reviewing extracted data for adverse events worries that a problem could sit unnoticed in row thirty of a long table. He would like the trouble spots gathered in one place.

The clinical-note-extract skill, which belongs to the healthcare plugin in Anthropic's anthropics/healthcare repository, tells Claude to give a bullet list of flags below the review table. The list covers four kinds of item: range violations, unvalidated codes, conflicts and the long-note caveat. The first two correspond to statuses in the table itself. A range violation is an out-of-bounds numeric value, marked `⚠ range`. An unvalidated code is a code-typed field where MCP was unavailable or found no match, marked `⚠ unvalidated`. The flags follow the completeness line, which counts requested, populated and null fields, and come before the offer to save files.